# Inference hooks: an introduction

Inference hooks give a Claude Enterprise organization a checkpoint in front of Claude. The organization, or a security vendor acting for it, runs an HTTPS service called the AI security server. Anthropic sends that server governed prompts and tool calls, and in beta the details of some uploaded files, and waits for a verdict of allow or deny before Claude acts. When the server denies a request, the model never receives it.

Two groups work with the feature. Security and compliance teams rely on it to apply data policies inline, and developers write the server that judges each request.

## Where the check happens

The hook executes on Anthropic's servers, at the point after a request has left the client and before the model runs. That placement has two consequences. Every governed request gets the same treatment across all Claude products in the organization, and user devices need no installation or deployment of any kind. File checks, the beta capability for uploads, are also server-side, but their reach is narrower: they cover only some uploads on claude.ai.

## What triggers a check

A hook event is the moment at which Anthropic asks for a verdict. Three exist: `prompt`, `tool_call` and `file`. The `prompt` event fires a single time for each governed inference request, ahead of inference. It depends on the **Check prompts and tool calls** setting, which starts out turned on.

## Who can use it

Only Claude Enterprise organizations have Inference hooks. Setting them up takes the `organization:manage` permission in claude.ai, and just two roles hold it: Owner and Primary owner.